Removing the `cache-diagnosis-2026-04-07` beta header from Claude API requests became optional cleanup on September 23, 2026. Code could drop the header, because it was no longer required, or keep it, because requests carrying it behaved as before. Opting in was done by including the `diagnostics` object on the Messages request. The change marked the end of the beta for cache diagnostics.